**Q: Would a different key or a query parameter unmask the employee behind an Access Transparency event?**

No. Access Transparency, which logs views of your covered content by Anthropic personnel, doesn't disclose individual employee identity. Every `anthropic_access` event on the Compliance API Activity Feed carries the same `actor` object:

```json
"actor": { "type": "anthropic_actor", "email_address": null }
```

Since that value is always identical, it can't distinguish one reviewer from another. What you get instead is attribution at team level. The `accessor_department` string names the Anthropic team that performed the access, for example `Safeguards`. To summarize events by who was involved, group them on `accessor_department`, and read `reason_code` alongside it to see why the access took place.